**When caps set in spring no longer fit autumn's work**

Marisol set everyone's spending caps when her architecture firm adopted Claude Enterprise. Months later, project leads mention half-finished work stalling near month's end, and she wonders whether her original numbers still make sense.

The time at limit view, at the top of the Usage page in Organization settings > Usage, is the check for this question. It shows how often members reach their spend limits. If that figure is rising, members are getting blocked in the middle of tasks, a sign that the limits may not fit how people work.

Marisol can fix it without leaving the page, in one of two ways. She can raise a default limit, or she can increase the limits of only the members who actually reached them. Since just her rendering specialists keep hitting the ceiling, she chooses the second option.